**Q: I gave Claude location access on Android a while back and want to tighten it. Where's that setting?**

It's in your phone's settings, and you can change it at any time. Go to Settings > Apps > Claude > Permissions, where permissions are listed under **Allowed** and **Not allowed**. Open the one you want to change and pick an option:

- "Allow only while using the app"
- "Ask every time"
- "Don't allow", which removes the permission

Claude for Android's other capabilities remain usable if you remove one permission. Access to health data is the exception to this path: permissions for Health Connect, Android's health data platform, are managed separately under Settings > Apps > Health Connect > App permissions > Claude.